**`helm list` and `.env`: two ways to find a tunnel release**

`helm list -n mcp-tunnel` and the `.env` file answer the same question for different installs of a Claude Enterprise MCP tunnel: which release is deployed. The command applies to an install made with `helm` and shows the chart version, the number that releases are listed under.

```bash
helm list -n mcp-tunnel
```

The `.env` file applies on Docker Compose. It sits in the deployment directory and holds image digests that you match to a release.